Package installation for Agent Skills follows one rule on the Claude API and another in Claude Code. Agent Skills are bundles of instructions and optional scripts that extend Claude. The Claude API permits no installation during execution, which leaves a Skill with the pre-installed packages alone. Claude Code discourages global installation: a Skill there should install packages only locally, so that it does not interfere with the user's computer.